**No console or network reads until you opt in**

A developer using Claude to debug a web app may notice that `read_console` and `read_network` never get called. They start out disabled, as do `file_upload` and `javascript_exec`, and those last two should stay that way without a real need. The other 27 members are available by default. Every call supplies just its member's documented parameters in `input`, and leaving out an optional `tab_id` targets whichever tab is active. All 31 members belong to the Claude API's browser use tool, `browser_toolset_20260801`.